The Oxford Economics MCP connector, according to its Claude marketplace listing, can be used to generate several kinds of output from Oxford Economics sources. The listing names concise explanations, summaries, report-backed analysis, assumptions, risks, conclusions, and data tables. The connector includes two tools, EconomicAnalysis and EconomicData.